**Q: How do I cap how long a Claude Approvals classifier runs and what it spends? What are the units?**

Set `time`, `cost`, or both under `budget` in the classifier's `def.yml`:

```yaml
budget: { time: 300, cost: 5 }
```

That example allows 300 seconds and $5. The `time` key is in whole seconds, with a default of `600` and a maximum of `3600`. The `cost` key is in whole US dollars, and both its default and its maximum are `10`. If you ask for more than a maximum, the run gets the maximum and Approvals warns you.

A run that reaches either limit stops, and a rule's condition then reads `incomplete`. The `cost` limit applies to estimated spend, so the bill can be higher. Claude Approvals is in public beta for organizations on Team and Enterprise plans.